**Starting Claude Code in an IDE terminal no longer installs the extension**

Launching Claude Code inside an IDE's terminal does not install its IDE extension or bring it up to date any more; version 2.1.318 removed that step. Users who want the extension installed or updated can go to their editor's extensions view, or they can open an outside terminal and use the `/ide` command there.